Ten minutes, or 600 seconds, is how long the reference lasts that `auth.claude.com` issues once it accepts values pushed by your back end. The acceptance arrives as HTTP 201 with a two-field JSON body, for example `{"request_uri": "urn:ietf:params:oauth:request_uri:EXAMPLE", "expires_in": 600}`. The reference is the `request_uri`, which the browser then carries to the authorization page in place of the values themselves. These details belong to the pushed authorization request of Sign in with Claude, a beta service whose parameters can change.